**Worked example: fixing issue SHOP-1A with Sentry autofix**

Suppose a developer is trying the Sentry autofix quickstart from `anthropics/claude-quickstarts` on its `demo-app/`, an Express checkout service that returns a 500 for any cart without a coupon code. The demo already lives in its own GitHub repository.

On the Sentry side, the demo app's environment holds the project's DSN as `SENTRY_DSN`, and the quickstart's `.env` holds the project slug as `SENTRY_PROJECT`. The organization has the GitHub integration, with the repository added to it.

In the demo app, the developer runs:

```bash
npm start
npm run break
```

A new issue appears. Looking it up in Sentry, or through the Sentry plugin, gives its short ID, here SHOP-1A. Back in the quickstart directory:

```bash
npm run fix -- SHOP-1A
```

A Claude Managed Agents session starts with the issue-fixer agent, which uses an Opus model. Through the Sentry MCP tools `get_sentry_resource`, `search_*` and `analyze_issue_with_seer`, it can read the issue and the analysis from Seer, Sentry's root cause feature. With bash, read, edit and grep it reproduces the bug, fixes it and pushes a branch following the pattern `autofix/<short-id>`. The whole fix takes a few minutes, and Seer by itself can take five.

To finish, the agent calls `open_pull_request`, a custom tool that the host answers through the GitHub API. The host adds "Fixes SHOP-1A" and sends back the pull request URL, or an error. That line links the pull request to the Sentry issue because the repository was added to the organization's GitHub integration.